Last week Rafael, a solo developer building a writing assistant, cleared a failed memory-cleanup job out of his job list. Today a colleague asks what went wrong in that run. The job no longer shows up in the list, and Rafael assumes the record is lost.

The record is still reachable. Rafael's job was a dream, the asynchronous job in the Claude API's Dreams API that reads a memory store and past sessions and writes a reorganized version of the store. Archiving a dream hides it from the default list of dreams, but an archived dream can still be fetched by its ID, the value that starts with `drm_`. If Rafael has that ID in his logs, he can retrieve the dream directly.

What he can't do is reverse the archiving, because it can't be undone. The Dreams API is in research preview, so its shapes may change.